An engineer at a yoga studio chain is wiring up the button that puts members into a live online class. He has the member's name, the class's meeting number and its password, and he wonders how to hand them over and in what form. The React Native join-meeting example in the Zoom plugin, a partner-built Claude plugin in the anthropics/knowledge-work-plugins repository, passes them to `zoom.joinMeeting` from `@zoom/meetingsdk-react-native` as one object with four fields: `userName`, `meetingNumber`, `password` and `userType`.

```tsx
import { useZoom } from '@zoom/meetingsdk-react-native';

const zoom = useZoom();

await zoom.joinMeeting({
  userName: 'participant-name',
  meetingNumber: '123456789',
  password: 'meeting-password',
  userType: 1,
});
```

In this example `meetingNumber` is a quoted string even though it contains only digits, and `userType` is set to `1`. The name, number and password shown are placeholders, so he swaps in the member's name and the real class values.